The initiating-coverage skill in anthropics/financial-services, Anthropic's five-task workflow for equity research initiation reports, sets out what Claude should do when a user explicitly asks for all 5 tasks or the entire workflow. Claude is told not to chain the tasks together. It should explain that the skill currently supports executing one task at a time, then ask, "Would you like to start with Task 1 (Company Research)?"